Before touching production, the builder of a chess analysis coach on `claude-fable-5-1` wants to know exactly which reasoning disappears when a broken chat is rescued. The chat holds two thinking blocks that fail the preserved-thinking prefix check because earlier content changed, and the Claude API rejects it with a 400.

Setting `thinking.block_binding.prefix_mismatch_behavior` to `"drop_block"`, with `type` set to `"adaptive"` and the beta header `anthropic-beta: thinking-binding-controls-2026-08-01`, makes the next request succeed. The API drops both invalid blocks and lists each one in the `input_transformations` array, which answers the builder's question. A third thinking block produced after the change is kept on the following request, as are later ones, while the first two are dropped each time. That holds after a single change; a change on every turn loses earlier thinking every turn. Dropping can cost more and can affect output quality and latency.